# Migration note: moving an async tool loop onto message threads

You have a working loop on the Claude Messages API in which async tool calls get a running result first and a late result afterward, and you now want to send it with `thread`. Message threads support async tools with limits, and four things change.

**Setup happens once.** A thread begins with a create request, and the requests after it are continue requests, which can't send `tools`. The wait tool, which Claude uses to wait for async calls, therefore has to be declared at creation. Should you miss it, replay the conversation in a new create request that declares it. The replay alters `tools`, so on some models you leave out the `thinking` blocks.

**Call duration now matters.** Threads are short-lived. A call that takes minutes can finish after its thread is gone, and the request carrying its late result gets a 404 error. Look at how long your tools run. Where most late results would meet that fate, keep sending the conversation without `thread`.

**A new error path is required.** A continue request that sends a result can fail with a 404 error and the code `thread_not_found`. Recent use of the thread is no protection. Certain threads refuse late results altogether, and you learn that only from this error, so handle it on every late result. Keep your own copy of the conversation, because recovery is a replay in a new create request that includes the result.

**Compaction can take a conversation off threads.** With compaction at a token threshold, a `compaction` block may appear while a call is still running. Send that conversation without `thread`.